**Skills in Claude Code**

Claude Code picks up skills, custom instructions written in SKILL.md files, from a `skills/` directory. According to Anthropic's guide to creating Skills, a developer creates that directory in the plugin or project root and adds skill folders, each containing a SKILL.md file. Claude discovers and uses the skills automatically when the plugin is installed. The guide's example structure is:

```
my-project/
├── skills/
│   └── my-skill/
│       └── SKILL.md
```